The 3P updates guide in the internal-comms skill of anthropics/skills assigns a time window to each section of a Progress, Plans, Problems report, which Claude uses when gathering content. Progress draws on anything between a week ago and today. Problems uses that same backward-looking window. Plans looks forward instead, taking in anything from today through the next week.